**Three failed deletes in yesterday's log: a 409, a 429 and a 503. For which of these projects might sessions already be missing?**

The 429 and the 503 are the ones to suspect. For projects in the new projects experience, the Claude Enterprise Compliance API's Delete project endpoint can return a 429, or a 503 with no error code, after it has removed some of the sessions, and removed sessions stay deleted. The 409 is different. When Delete project returns 409 Conflict because a session blocks the delete (such as the session of a thread connected to the owner's computer), nothing in that project was deleted. Its sessions and attachments were left as they were before the call.